**Field map: from your application's data to vault builders**

An application that lets a user link Slack to a Claude agent ends up with values from three places: its user records, its OAuth client registration and the user's tokens. In Claude Managed Agents these go into a vault, the store for MCP server credentials, through the Java SDK's beta `client.beta().vaults()` calls. The table maps each value, using a vault that represents one end user, Alice.

| Value | Builder | Call |
|---|---|---|
| User's name | `VaultCreateParams` | `displayName("Alice")` |
| Her ID in your system | `VaultCreateParams.Metadata` | `putAdditionalProperty("external_user_id", JsonValue.from("usr_abc123"))` |
| Label for the link | `CredentialCreateParams` | `displayName("Alice's Slack")` |
| MCP server | `BetaManagedAgentsMcpOAuthCreateParams` | `mcpServerUrl("https://mcp.slack.com/mcp")` |
| Access token | same | `accessToken("xoxp-...")` |
| Expiry | same | `expiresAt(OffsetDateTime.parse("2026-04-15T00:00:00Z"))` |
| Token endpoint | `BetaManagedAgentsMcpOAuthRefreshParams` | `tokenEndpoint("https://slack.com/api/oauth.v2.access")` |
| OAuth client ID | same | `clientId("1234567890.0987654321")` |
| Client secret | same | `clientSecretPostTokenEndpointAuth("abc123...")` |
| Refresh token | same | `refreshToken("xoxe-1-...")` |
| Scopes | same | `scope("channels:read chat:write")` |

Three rows involve a conversion. The user ID is wrapped as a `com.anthropic.core.JsonValue` before it enters the metadata builder. The expiry becomes an `OffsetDateTime`. A collection of scopes is joined into one space-separated string.

Assembly follows the table from the bottom up. The refresh params go into `.refresh(...)` on the OAuth create params, and those go into `.auth(...)` on `CredentialCreateParams`. The finished object is the second argument of `client.beta().vaults().credentials().create(vault.id(), params)`, which runs after the vault itself has been created.